An engineering manager asks Sota how often Claude Code sessions never got a machine last week, and why. Until now Sota has answered by counting complaints in the team chat.

His company uses a Claude Code self-hosted environment, in public beta on Team and Enterprise plans, with the optional orchestrator that starts runners (the processes that execute cloud sessions) as sessions queue. On Claude Code v2.1.328 or later, the orchestrator exposes `claude_code_self_hosted_orchestrator_sessions_given_up_total{cause}`. This Prometheus counter records the times Anthropic gave up starting a runner for a session. The `cause` label is `lease_expiry`, `retries_exhausted`, or `hook_declined`.

With several orchestrator instances, this series is combined with `SUM`, unlike `pool_pending_sessions` and `pool_active_sessions`, which need `MAX`:

```
sum by (cause) (claude_code_self_hosted_orchestrator_sessions_given_up_total)
```